An account plan can be fitted to what the user sells and to the user's ideal customer profile (ICP), provided that company context is available. The reference file named for that context is `references/my-company-context.md`, and the tailoring applies to the executive summary, opportunities and action items. Claude receives this instruction in step 5, synthesis, of `generate-account-plan`, a Common Room plugin command in Anthropic's anthropics/knowledge-work-plugins repository.